**An empty entry in `user_profile_ids[]`**

The `user_profile_ids[]` query parameter of the Claude API's beta List External Storage endpoint (`GET /v1/organizations/external_storage`) normally holds user profile IDs of the form `uprof_...` and returns storage bound to one of them. An empty entry in the array has its own meaning: it matches External Storage that is bound to no user profile. The array is limited to 10 entries in total, counting repeats.

```
GET /v1/organizations/external_storage?user_profile_ids[]=
```